**Q: I've seen tools report a green test run when nothing was executed. How does `modernize-verify` in the Code Modernization plugin guard against that?**

The verification command of this Claude Code plugin runs the tests again from clean. It deletes the build output, runs the full suite, and takes the counts from the test runner's own result files or from a saved log. A run that executed no tests, or that skipped them, is treated as a failure. A count that the command merely typed in does not count.

The same step also confirms that the legacy source is untouched. It does this by checking file times, without running anything inside the analyzed tree.